# Worked example: reading four computer use calls

An application that declares `computer_toolset_20260801` in a Claude API request receives desktop actions as `tool_use` blocks. The `name` field identifies the member tool (one action of the toolset), `toolset_name` is `"computer"`, and `input` carries that member's parameters. Suppose Claude is working through a long form in a desktop application.

First comes a scroll:

```json
{
  "type": "tool_use",
  "id": "toolu_01Yc5h8UmZ2xNv4qA7bP9fRd",
  "name": "scroll",
  "toolset_name": "computer",
  "input": {
    "coordinate": [500, 400],
    "scroll_direction": "down",
    "scroll_amount": 3
  }
}
```

Your executor turns the wheel three clicks downward at position `[500, 400]`.

Next, to move between fields, Claude calls `key`:

```json
{
  "type": "tool_use",
  "id": "toolu_01Sb4g7TkY9wLu3pX6zM8eQc",
  "name": "key",
  "toolset_name": "computer",
  "input": { "text": "Tab", "repeat": 4 }
}
```

This single block means four presses of Tab.

A small label then prompts a `zoom` call whose input is `{"region": [100, 200, 400, 350]}`. The four numbers are the top-left and bottom-right corners of an area that Claude wants to inspect at full resolution, and the result is an image of that area.

Last is `cursor_position`, whose input is the empty object `{}`. No image is needed here. Reply with a short text result in screenshot pixels, for example `X=512, Y=384`.

Reading `toolset_name` matters when the browser use tool, meant for tasks that stay inside webpages, is declared in the same request. Both toolsets have members with names such as `key` and `screenshot`, and `toolset_name` tells the calls apart. The toolsets operate independently, and each keeps its own coordinate frame.